Sales reps at an auto dealership group often skip claude.ai projects and label their individual chats with a store's code instead. The developer's monthly report files all of that spending under `null`.

That is how the Usage and Cost Analytics API's beta reports by project tag work on Claude Enterprise. Grouping by `tags.claude_project[cost_code]` looks only at tags set on the project itself. Usage that happens outside any project gets no tag value, regardless of a tag on its chat or session.

The dealership has two ways to see the labeled chats counted. The spend by project or tag page in claude.ai (claude.ai/admin-settings/usage/projects) includes chat and session tags in its totals, which is why its numbers can differ from the API report. For code, including chat and session tags in a report is a separate option from reporting by project tag.